Account-level outbound calling scopes for Zoom Phone, as listed in the Zoom plugin's granular OAuth scopes reference (anthropics/knowledge-work-plugins), are these four, each also available with `:master` in place of `:admin`:

```
phone:read:list_outbound_calling_rules:admin
phone:write:outbound_calling_rule:admin
phone:update:outbound_calling_rule:admin
phone:delete:outbound_calling_rule:admin
```

The read scope gets the countries and regions or lists exception rules. The write scope adds an exception rule. The update scope changes an exception rule or the countries or regions, and the delete scope removes an exception rule.